`OK` is the output from `openssl verify` that lets you continue switching a Claude Enterprise MCP tunnel to a certificate authority (CA) that setup added. It shows that the install's stored CA signed its stored server certificate. Any other result means that you stop and revoke nothing. The check needs OpenSSL 3 and comes before the new certificate is served. On Docker Compose, it looks like this:

```bash
sudo openssl verify -no-CApath -no-CAstore -CAfile data/ca.crt data/tls.crt
```

Research preview tunnels use this check on release 3.0.0 or later only.